**`claude_science_cloud_execution_disabled` has `previous_value: null` in our compliance activities. Does null mean cloud execution was blocked until someone configured it?**

It means the opposite. For this update type, a null `previous_value` says the setting had not been set for the organization, so it did not restrict Claude Science.

The setting itself is a restriction: it keeps Claude Science from running code in Anthropic-hosted cloud environments. Watch the `_disabled` suffix when you read it next to the many types that end in `_enabled`. The entry sits in the `updates` array of a `ClaudeOrganizationSettingsUpdated` activity from the Compliance API endpoint `GET /v1/compliance/activities`. This example shows the setting getting a value where none had been set:

```json
{
  "type": "claude_science_cloud_execution_disabled",
  "current_value": true,
  "previous_value": null
}
```